**`baseline.jsonl`, `examples.jsonl` and `race.jsonl`**

`results/baseline.jsonl`, `results/examples.jsonl` and `results/race.jsonl` are result files of the Claude Cookbooks latency cookbook, whose eval is `desk_agent`. The first holds the baseline run without caching, so `caching` is `"off"`. The second holds three of that run's tasks in the shape `baseline_task()` returns. The third holds the final run behind "Putting it all together". It was made under the same loop rules, but its seconds are timed by the authors' client and include the network.